**Two prompt rewrites in a row each scored slightly cheaper than my current Claude prompt. That's two wins, so I keep iterating, right?**

Only if the margins were larger than your eval's noise band, meaning the variation you see between repeated runs. In a cost-reduction search for a Claude app, a variant beats the incumbent (the best prompt so far) only when its advantage goes beyond that band. A small edge inside the band counts as a miss. If both of your rewrites landed inside it, you have two consecutive misses, and that is the signal to end the prompt rounds and keep the incumbent. Separately, prompt work is capped at about 3-4 rounds per model, whatever the results.